The `model` field of a Claude API request is excluded from the prefix compared for preserved thinking, so changing it never fails the prefix check by itself. It leads to a different test. A thinking block's `signature` records the model that produced it, and the model check asks whether the model now reading the block can read blocks from that producer. This check runs first, before the prefix check, and it is reported under its own name, `model_binding_mismatch`.